# How to narrow Claude API cost reports to Claude Tag or claude.ai Projects

The beta Get Cost By Dimension endpoint, `GET /v1/organizations/analytics/cost`, returns an organization's USD cost for a date range, whether or not a seat user can be credited with it. Filters reduce that total to one product area.

**1. Filter Claude Tag by spend category.** Claude Tag is Claude in Slack. Pass `claude_tag_categories[]` with any of `dm`, `engaged`, `monitoring`, `proactive` or `scheduled`. Usage that has no category never matches.

```
GET /v1/organizations/analytics/cost?starting_at=2026-03-01T00:00:00Z&claude_tag_categories[]=dm&claude_tag_categories[]=scheduled&group_by[]=claude_tag_category
```

**2. Filter Claude Tag by person.** Pass `claude_tag_user_ids[]` with Slack user IDs such as `U0123ABCDEF`; claude.ai user IDs are the wrong identifier here. The filter never matches usage outside Claude Tag, nor Claude Tag usage that is not attributed to a single user. `group_by[]=claude_tag_user_id` gives per-user values.

**3. Filter by claude.ai Project.** Pass `claude_project_ids[]` with Project IDs, which look like `claude_proj_...` or `chan_...` and are matched exactly. Usage outside any Project never matches. Add `group_by[]=claude_project_id` to see each Project separately.

**4. Respect the list size.** Each of these array filters takes at most 100 items: `actor_ids[]`, `actor_types[]`, `agent_ids[]`, `api_key_ids[]`, `claude_project_ids[]`, `claude_tag_categories[]`, `claude_tag_user_ids[]`, `context_windows[]`, `deployment_ids[]` and `environment_ids[]`. A list of 150 Slack users has to be divided between two requests.